Two partners in a ceramics studio keep their planning in Notion and want the reorder plan to appear there without replacing last month's page.

The restock skill in Anthropic's Small Business plugin follows the owner's stored output preference. When it is docx, md, notion or canva, Claude is told to deliver the same reorder plan in that form:

- **docx or md:** a DOCX or markdown file.
- **notion:** a Notion page created via the connector, in a named destination, never overwriting.
- **canva:** a Canva Doc created via the Canva connector, as a new design each run, named with the date, with tables turned into lists.

With a notion preference, the partners get a new page and the old one stays. If Notion or Canva is not connected, Claude falls back to the visual artifact, an HTML page, and says that is why.